**What no-op detection returns**

No-op detection decides whether an agent update in Claude Managed Agents (beta) produces a version. Agents are versioned configurations, and an update normally generates a new version when the configuration changes. If the update changes nothing relative to the current version, the API creates no version and returns the existing one. The optional `version` field is still checked: a value that doesn't match the agent's current version returns a 409, even when the fields sent equal the stored values.